**Last step before the retention settings: is there one command that flips an AWS account into the end-customer ZDR program on Amazon Bedrock?**

There is, and it completes the opt-in stage of offering zero data retention (ZDR) to your end customers:

```bash
aws bedrock put-trusted-access-program-account-enrollment \
  --program-identifier anthropic-zdr-platform \
  --opt-in enabled \
  --region us-east-1
```

A status of `enabled` tells you that the account is opted in. Three things must be true before you run it. Anthropic has approved the AWS account, the program status reads `eligible`, and every bit of traffic that isn't eligible for ZDR has already left the account. That last condition matters because opting in applies ZDR to everything that the account sends to the models in AWS's program.